**Are there separate Python methods for attaching a Claude Tag Bundle to a Slack channel versus a workspace?**

One method handles both, and only the `target` changes. The first argument is the ID of the Bundle, a named set of access for Claude:

```python
import anthropic

client = anthropic.Anthropic()

channel_target = client.beta.organization.claude_tag.bundles.targets.create(
    "capp_011CZkZjLP1cWxj5EtMmdgbq",
    target={
        "type": "slack_channel",
        "slack_channel_id": "slch_011CZkZmRt4vNq8sHbYw2KdX",
    },
)

workspace_target = client.beta.organization.claude_tag.bundles.targets.create(
    "capp_011CZkZjLP1cWxj5EtMmdgbq",
    target={
        "type": "slack_workspace",
        "slack_workspace_id": "slws_011CZkZnWa7xPc3uJfZe5LgT",
    },
)
```

Choose the target with care. A channel's members can use its Bundles through Claude, and a workspace attachment reaches public channels too, so put sensitive Bundles on private channels only. The Claude Tag API is in beta for Claude Enterprise organizations, and attaching needs the `write:claude_tag` scope.